**How to prepare and test keys for the road trip planner quickstart**

The road trip planner, in `managed-agents/roadtrip-planner` of Anthropic's claude-quickstarts repository, is a Next.js chat built on Claude Managed Agents. It needs Anthropic authentication and two vendor keys before anything is provisioned.

1. **Authenticate to Anthropic.** Run `ant auth login`, which the `ant` CLI and the app both use. Alternatively, create an API key at platform.claude.com and uncomment `ANTHROPIC_API_KEY` in `.env`. Either way, your organization must have Managed Agents access.
2. **Get the vendor keys.** `NATIONAL_PARK_SERVICE_API_KEY` costs nothing and is emailed instantly after you request it at nps.gov's developer page. `WINDY_API_KEY` comes from the free tier of Windy's point-forecast product.
3. **Create the env file** and enter both vendor keys:

```bash
cp .env.example .env
```

4. **Test the keys from your own machine** before the agent's sandbox is involved:

```bash
set -a; . ./.env; set +a
curl -sS "https://developer.nps.gov/api/v1/alerts?parkCode=acad&limit=1" -H "X-Api-Key: $NATIONAL_PARK_SERVICE_API_KEY" | head -c 300
curl -sS -X POST "https://api.windy.com/api/point-forecast/v2" \
  -H "Content-Type: application/json" \
  -d '{"lat":44.35,"lon":-68.21,"model":"gfs","parameters":["temp"],"levels":["surface"],"key":"'"$WINDY_API_KEY"'"}' | head -c 300
```

The first call is a GET that carries the National Park Service key in an `X-Api-Key` header. The second is a POST that places the Windy key in the `key` field of the JSON body. Each should print JSON. If either returns a 403, the key itself is at fault and the quickstart is not, so fix the key before moving on to provisioning.